A news summarizing app on claude-opus-5-5 needs backup models for declined articles. The developer plans to name whichever models he likes and wants the backups to have a different output length limit from the first attempt.

Server-side fallback (beta `server-side-fallback-2026-07-01`, Messages API) retries a refused request on models listed in `fallbacks`, but the choice isn't open-ended. Each model named must be one of the requested model's permitted fallback models, so he checks his picks against those permitted for claude-opus-5-5. A list for that model can look like this in a Python SDK request:

```python
fallbacks=[
    {"model": "claude-opus-5"},
    {"model": "claude-opus-4-8"},
],
```

His second wish is supported. An entry in the list can change settings for its own attempt, such as `max_tokens`, so a backup model's limit can differ from the one used on the first attempt.